Lukas, a backend engineer at a furniture shop, wants his support bot to check an order without the whole purchase record landing in its conversation. Anthropic's article "Building multi-agent systems: When and how to use them" shows a Python pattern for this context isolation. An example `OrderLookupAgent` class makes its own call, with its own messages list and an order-details tool, and returns only an extracted summary:

```python
class OrderLookupAgent:
    def lookup_order(self, order_id: str) -> dict:
        messages = [
            {"role": "user", "content": f"Get essential details for order {order_id}"}
        ]
        response = client.messages.create(
            model="claude-sonnet-5-5",
            max_tokens=1024,
            messages=messages,
            tools=[get_order_details_tool]
        )
        return extract_summary(response)
```

The example `SupportAgent` class then injects the status and purchase date into its own prompt instead of the full history:

```python
order_summary = OrderLookupAgent().lookup_order(order_id)
context = f"Order {order_id}: {order_summary['status']}, purchased {order_summary['date']}"
messages = [
    {"role": "user", "content": f"{context}\n\nUser issue: {user_message}"}
]
```

The main agent's context stays clean because the full order history exists only in the lookup call.